A father in Bogotá needs a blender for making baby food and has no idea which models suit the job. With Zapia, BrainLogic's AI assistant for Latin American consumers, he can type the question in his own words inside a messaging app. For product discovery, Zapia relies on Claude: the model analyzes the natural language query, accesses product databases and returns personalized recommendations. If he decides to buy, Zapia can also guide him through the purchase process, answering his questions along the way and facilitating the transaction directly in the messaging app. Anthropic's case study on Zapia lists these two capabilities as product discovery and recommendations, and purchase assistance.